**I've used the PowerPoint and Excel Skills on claude.ai and figured they'd be in Claude Code too. Why can't I find them?**

They aren't offered there. Anthropic's pre-built document Skills, which cover PowerPoint, Excel, Word and PDF, are not available in Claude Code. You can use them on claude.ai and through the Claude API, where their `skill_id` values are `pptx`, `xlsx`, `docx` and `pdf`.

Claude Code does support custom Agent Skills. You write one as a directory containing a `SKILL.md` file and put it in `~/.claude/skills/` for personal use or in `.claude/skills/` for a project, and Claude finds it and applies it automatically. The open-source Claude API skill also ships with Claude Code.